The `buddy/` directory sits in the local clone of the `build-with-claude` repository and holds the MicroPython payload for the Cardputer-Adv. In Anthropic's cwc-makers plugin, the `m5-onboard` provisioning skill installs that payload onto `/flash/` on the device. The plugin's `cardputer-buddy` skill, which handles app changes after provisioning, instructs Claude to do its work inside that clone.